**Leaf entry (Access Transparency transparency log)**

A leaf entry is the byte string that represents one Access Transparency event in an organization's transparency log, a beta feature read through the Claude Compliance API. It has two parts: a single schema-version byte, then canonical JSON as defined by RFC 8785, the JSON Canonicalization Scheme. The JSON holds the fields of that leaf version, with values taken from the event exactly as the Activity Feed (`GET /v1/compliance/activities`) serves it. Each leaf version is a fixed set of fields, and every field in the set is either required or optional.